An organization may find that it can still switch its Claude Code managed settings mode, as long as the switch would not copy the organization settings into a new default, while it can no longer reorder RBAC Groups, create or delete group settings, or create or clear the default settings. That pattern marks the settings history limit, the cap on stored versions of settings documents, which the beta Claude Code Managed Settings API reports as `settings_history_limit_exceeded`.